**Making Claude wait for a subagent in interactive Claude Code**

Suppose you want a reviewer subagent's report in hand before Claude goes further. In interactive Claude Code that takes three steps: disable fork mode, start fresh by rerunning `claude` in your shell or opening a new VS Code conversation, and state the wish in your prompt, such as "run the reviewer subagent and wait for its report". Fork mode is disabled through an environment variable, which `settings.json` can hold:

```json
{ "env": { "CLAUDE_CODE_FORK_SUBAGENT": "0" } }
```

The variable is `CLAUDE_CODE_FORK_SUBAGENT`, and `0` means off.